# Troubleshooting: organization reasons that stop Code Mode

**Applies to:** Claude Code's Code Mode, an experimental feature (off by default) in which Claude writes JavaScript to make tool calls.

**Symptom:** The session opens with `Code Mode (experimental) isn't available` and one of the reasons below.

## `couldn't read your organization's settings or policy`

1. Start Claude Code again.
2. If your Enterprise Admin Console sign-in ended, run `claude auth login` and select your organization.
3. If the reason persists and your network blocks `api.anthropic.com`, ask your administrator to allow that host.

An alternative exists for people who use a cloud provider and don't use the Enterprise Admin Console sign-in:

```bash
unset ANTHROPIC_API_KEY
claude auth logout
```

**Warning:** `claude auth logout` also removes saved MCP server logins and plugin secrets.

## `it isn't offered yet through a gateway or proxy`, with an Enterprise Admin Console sign-in

Look at `API provider` in the `/status` output. `Microsoft Foundry` and `Amazon Bedrock (Mantle)` are examples of providers that Code Mode's requirements rule out here, and for those you turn off Code Mode to silence the line. For a provider that isn't ruled out, apply the ordinary gateway fix, which is either connecting directly or turning off Code Mode when the gateway has to stay.

## Shorter fixes

- `your organization's settings don't allow it`: ask your administrator about the managed setting.
- `it isn't offered yet to organizations under HIPAA`: turn off Code Mode so that the line no longer shows.
- `couldn't save your answer`: this one is local, and it needs `~/.claude.json` to be writable.

Start a new session once the change is made.